`default_config` sets the baseline for the built-in toolset `agent_toolset_20260401` in Claude Managed Agents. Its shape is `{ "enabled": bool, "permission_policy": {...} }`: `enabled` switches tools on or off, and `permission_policy` decides whether calls run automatically, wait for approval, or get evaluated by the server. The values reach every tool in the toolset. A single tool departs from them only through its own entry in `configs`, as `web_search` does here.

```json
{
  "type": "agent_toolset_20260401",
  "default_config": { "enabled": true, "permission_policy": { "type": "auto" } },
  "configs": [{ "name": "web_search", "enabled": false }]
}
```